Planning how an AI tool should reason like a stylist was the step J.Crew's product team took before prototyping Style Advisor, its AI stylist that launched on JCrew.com on November 12, 2026. For that planning the team chose the model Anthropic offers for complex, open-ended work, which is Claude Fable 5.1.